Getting up to 300,000 output tokens from a model such as Claude Opus 5.5 depends on both where the request is sent and which model it names. The request has to go through the Message Batches API, because the feature works nowhere else, and the model needs an entry for a batches ceiling in the output limits table. The feature with these requirements is extended output, in beta under the header `output-300k-2026-03-24`.